Sending a prefix to Claude three times without caching costs 3× base input. With a 1-hour cache entry on a model that bills reads near 0.1×, one write and two reads total 2× + 0.2× = 2.2×, so three requests is the least that pays. A 5-minute entry needs only two, since 1.25× for the write plus 0.1× for a read is 1.35× versus 2×. These counts are the prompt caching break-even. Models with lower read rates, like Claude Fable 5.2 at 0.025×, shift the arithmetic in proportion.